**Incident runbook: the agent identity signing key has leaked**

*Applies to:* self-hosted Claude Managed Agents servers that sign short-lived tokens naming agents. A *receiver* is an MCP server or gateway that verifies those tokens against your published *key set*, the public keys at your issuer URL.

**On your side, right away**

1. Publish a key set whose only member is a new key.
2. Clear the cache of the web host that serves the keys.
3. Restart every server with the new key.
4. Make sure that the leaked key isn't in the `published_key_files` setting.
5. Read each server's logs and check that `signing_key_id` shows the new key's ID.

**With each receiver's owner**

Publishing the new set doesn't end the exposure, because a receiver goes on accepting the leaked key until it has that set. Ask every owner to do three things:

1. Fetch or paste the new key set now.
2. Confirm that every instance of the receiver has dropped the leaked key.
3. After that confirmation, revoke each session or credential that was issued in exchange for your tokens.

**Before any later rollback**

Rolling back an upgrade starts the old release from its old values files (Kubernetes) or its old Compose directory. Inspect them before you start. If they contain or refer to an earlier key, swap in the key now in use along with its files. In that case, also bring `published_key_files` in line with the current settings, since the old list can put the leaked key back in your key set.